If an agent's `web_search` and `web_fetch` calls never produce a search result or a page, check the networking of its Claude Managed Agents (beta) cloud environment. In `limited` mode, an allowlist with no hosts has exactly this effect. Setting `allow_package_managers` or `allow_mcp_servers` to `true` does not help, since neither opens a host to the web tools. The hosts must be listed in `allowed_hosts`.